**Tying an agent's access token to one MCP server**

An access token minted for an agent in Claude Managed Agents should be addressed to the MCP server that the token request named. Anthropic names that server in a form parameter whose value comes from your protected resource metadata, sent alongside the signed JWT that identifies the agent. That JWT is the workload authorization grant (in beta, access by request), and the parameter is `resource`. Only when the grant has cleared every check does the authorization server return a bearer token, and that token's audience is restricted to the `resource` value.